**Simulating a slow model or process when testing a Claude Code mod**

To check how a Claude Code mod behaves while a model or process is taking its time, the test's stub for that call has to delay its reply. A stub is the function registered with `on` that responds instead of Claude Code. With a mock clock from `mock.clock(on)` in `claude-code/testing`, the stub can wait on mock time and respond only after the test has advanced far enough, for example with `clock.advance`. The waiting line placed in the stub is `await clock.sleep(2000)`.